# Glossary: field names in Claude Managed Agents webhooks

The entries below define the names that a receiver meets when it handles webhooks from Claude Managed Agents (beta, Claude API and Claude Platform on AWS). Every event type uses the same payload structure:

```json
{
  "type": "event",
  "id": "whe_9d5c1f7e...",
  "created_at": "2026-03-18T14:05:22Z",
  "data": {
    "type": "session.status_idled",
    "id": "sesn_01XYZ...",
    "organization_id": "8a3d2f1e-...",
    "workspace_id": "c7b0e4d9-..."
  }
}
```

**`type` (top level).** The literal value `"event"`. It is not the field to branch on.

**`data.type`.** The event type, such as `session.status_idled`. Handlers switch on this field.

**`id` (top level, `event.id`).** The `whe_...` identifier of the event, equal to the `webhook-id` header. It stays the same across delivery attempts, which makes it the deduplication key: a second sighting is a retry and can be discarded.

**`data.id`.** The identifier of the resource to fetch, for example a `sesn_...` session. It sits beside `data.organization_id` and `data.workspace_id`.

**`created_at`.** The time at which the event occurred. Java and PHP spell it `createdAt`, while C# and Go use `CreatedAt`.

**`webhook-timestamp`.** A header stamped when one delivery attempt is signed. Each retry gets a new value so that the SDK's freshness check accepts it, which makes it unsuitable as the event time.

**`disabled_reason`.** A machine-readable explanation set when Anthropic switches an endpoint to `disabled`. It has three values:

- `auto-disabled: endpoint URL returned a redirect (3xx)`, applied immediately.
- `auto-disabled: endpoint URL resolved to an invalid address`, applied immediately when the URL resolves to a non-public IP address as Anthropic connects.
- `auto-disabled after sustained delivery failures`, applied after a sustained period of continuous failure.

Each can be undone by fixing the cause and re-enabling the endpoint in Console, unless a new endpoint replaced it.